**Q: We're moving a Claude app from the first-party API to a cloud provider. It relies on message threads and the MCP connector. Which destinations keep both?**

Claude Platform on AWS and Microsoft Foundry keep both. Message threads (beta `message-threads-2026-08-12`) and the MCP connector are in beta on those two platforms and on the first-party Claude API. Amazon Bedrock and Google Cloud Vertex AI support neither, so moving to one of them means finding a different approach or keeping those calls on the Claude API.

Check also whether the app combines server-side `fallbacks` with a message thread. That pairing is documented for the Claude API only, so don't assume it carries over to Claude Platform on AWS or Foundry.